The Create Tunnel Certificate endpoint of the Claude Admin API (`POST /v1/organizations/tunnels/{tunnel_id}/certificates`) works within a per-tunnel cap: an MCP tunnel holds at most two non-archived certificates. A certificate counts as non-archived while its `archived_at` field is `null`. The endpoint, which registers public CA certificates, is in beta, is deprecated and will be removed after a migration window.